**Okta handles sign-in for our employees, so I assumed it had nothing to offer machine-to-machine calls. Our nightly report generator is registered there as a service application. Is that any use for reaching Claude?**

It is. Workload Identity Federation (WIF) federates Okta service application identities to the Claude API, so the report generator can authenticate with the identity it already has in Okta. WIF is the Claude Platform feature that accepts short-lived identity tokens from an identity provider you run yourself, and for an organization that manages its service applications in Okta, that provider is Okta. Before setting it up, get familiar with the three concepts WIF is built on: service accounts, federation issuers and federation rules.